**Decision guide: where a failure surfaces in the Zoom Video SDK for Windows**

An application learns of SDK events through its implementation of `IZoomVideoSDKDelegate`. The entries below match a kind of trouble to the callbacks worth inspecting, with signatures from the Windows API reference of the partner-built Zoom plugin in Anthropic's knowledge-work-plugins repository.

**Trouble at session level.** Look at `onError(ZoomVideoSDKErrors errorCode, int detailErrorCode)`. For passwords, `onSessionNeedPassword` and `onSessionPasswordWrong` each pass an `IZoomVideoSDKPasswordHandler* handler`. Of the two `onSessionLeave` overloads, only one carries a `ZoomVideoSDKSessionLeaveReason eReason`; the other, like `onSessionJoin()`, has no arguments.

**A share fails to start.** `onFailedToStartShare` gives the `IZoomVideoSDKShareHelper*` and the `IZoomVideoSDKUser*`. It lacks the `IZoomVideoSDKShareAction*` that `onUserShareStatusChanged`, `onShareContentChanged` and `onShareContentSizeChanged` add as a third argument.

**A canvas subscription fails.** Only the video callback states a reason:

```cpp
virtual void onVideoCanvasSubscribeFail(ZoomVideoSDKSubscribeFailReason fail_reason,
                                       IZoomVideoSDKUser* pUser, void* handle) = 0;
virtual void onShareCanvasSubscribeFail(IZoomVideoSDKUser* pUser, void* handle,
                                       IZoomVideoSDKShareAction* pShareAction) = 0;
```

**Live transcription misbehaves.** Check `onLiveTranscriptionMsgError(ILiveTranscriptionLanguage* spokenLanguage, ILiveTranscriptionLanguage* transcriptLanguage)` and `onLiveTranscriptionStatus`. Messages themselves arrive as `ILiveTranscriptionMessageInfo* messageInfo` in `onOriginalLanguageMsgReceived` and `onLiveTranscriptionMsgInfoReceived`.

**The network is suspect.** Four callbacks cover it: `onUserVideoNetworkStatusChanged`, `onProxyDetectComplete()`, `onProxySettingNotification` and `onSSLCertVerifiedFailNotification`.

**A microphone, speaker or camera is suspect.** The device group consists of `onMicSpeakerVolumeChanged(unsigned int micVolume, unsigned int speakerVolume)`, `onAudioDeviceStatusChanged`, `onTestMicStatusChanged`, `onSelectedAudioDeviceChanged()` and `onCameraListChanged()`.